One Python request can ask an agent to list the files in its working directory without a separate send step. In Claude Managed Agents (beta), the instruction is wrapped in a `text` block, placed inside a `user.message` event, and handed over with the agent and environment IDs at session creation. The argument that receives the event is `initial_events` (Amazon Bedrock users should note that most session samples require changes there):

```python
seeded_session = client.beta.sessions.create(
    agent=agent.id,
    environment_id=environment.id,
    initial_events=[
        {
            "type": "user.message",
            "content": [
                {"type": "text", "text": "List the files in the working directory."}
            ],
        },
    ],
)
```